A sound engineer at a record label wrote a personal release-checklist extension, and the label's developer tries to roll it out to Claude in every artist channel in Slack. The request returns `400` with `plugin_not_available`.

The Claude Tag API (beta, Claude Enterprise organizations only) won't add a member's own plugin to a Bundle, the configuration attached to Slack channels or workspaces. Update Bundle Plugins accepts an added plugin only if your organization owns it or Anthropic publishes it, and only if content scanning doesn't withhold it.

Choosing an alternative from a marketplace that Anthropic publishes brings two more checks. The organization must not have hidden that marketplace, and some plugins need the marketplace added or the plugin approved in claude.ai beforehand. Leave the personal plugin out of `plugin_ids`, since one refused addition means nothing in the request is stored.